**How do I test my AWS federation setup for the Claude API by hand?**

*I configured Workload Identity Federation with STS and want proof that it works before touching application code.*

Do the token exchange yourself from inside the workload. Start by having the AWS CLI fetch an STS-issued identity token whose audience is the Claude API:

```bash
JWT=$(aws sts get-web-identity-token \
  --region us-east-1 \
  --audience "https://api.anthropic.com" \
  --signing-algorithm RS256 \
  --duration-seconds 300 \
  --query WebIdentityToken --output text)
```

The `--query WebIdentityToken --output text` flags leave only the token in `JWT`. Next, send that value as the `assertion` in a direct exchange at the Claude API token endpoint, `https://api.anthropic.com/v1/oauth/token`, and read the response. A working setup returns an `access_token` that begins with `sk-ant-oat01-`.